**When I run a cloud session from the Code tab in Claude Desktop, is there a way to look at the files Claude mentions, or see what a background command printed?**

There is. Claude Desktop v2.2553.0 (2026-09-17) added file viewing to cloud sessions in the Code tab, and it covers three things. File links in the session transcript open in the app. The Files pane can search the session's files, which helps when you want a file that the transcript didn't link. The Background tasks panel shows the output of background commands. If your app is older than v2.2553.0, update it to get these in cloud sessions.